Suggestions that are acceptable but generic are the probable result of asking Claude an open question such as how it would improve a list of five experiments. Such suggestions are the statistically most likely improvements, and being likely is not the same as being best. Learners see this in the vague-feedback step of lesson 15 in Claude Academy's beta course, AI Fluency for Scientists.